The thinking binding controls beta on the Claude API is enabled per request with this header:

```
anthropic-beta: thinking-binding-controls-2026-08-01
```

A request needs it in order to carry `thinking.block_binding`. When the field arrives and the header does not, the response is a 400 reading `block_binding: Extra inputs are not permitted`. The beta is not offered on every platform. On a platform that has it, sending the header resolves the error. On one that lacks it, the developer deletes `block_binding` and falls back on strip-and-retry, which means removing thinking blocks from the history and resending the request.